No warning appeared when the admin of a crop-advisory texting service saved a new list of trusted networks in the Claude Console, and he took the silence to mean that everything was covered. Twenty minutes later the service's servers were getting 403 `permission_error` responses and a remote teammate was blocked.

The save step of IP allowlisting (in beta) checks exactly one thing: whether the address of the person saving is on the list, so that they aren't about to lock themselves out. It does not check the organization's servers, its teammates, or an address that the admin might connect from tomorrow.

Covering those is the admin's job. He should add the public IPv4 and IPv6 addresses of the servers and of his teammate's network, save and confirm, and allow up to 15 minutes for the change to apply.